**Q: Should the commerce-agents shopping agent repeat my constraints back to me before showing results?**

No. The `search-discovery` skill in Anthropic's `anthropics/commerce-agents` repository tells the shopping agent to apply the constraints and let the results show that it did, instead of reading them back to the customer.

The skill lists what to pick up: the budget, the recipient, dates, sizes, intended use, and dealbreakers. These come from two places, the customer's message and the profile the agent was given. So when a message states a budget and the profile holds a size, the instruction is to apply both, and the options that appear are the evidence that both were taken into account.